Order of steps matters when you set up your own encryption key on Claude Platform or Claude Platform on AWS. Create the workspace, attach the key, and only then send traffic. Done in that sequence, the key becomes effective with the first request the workspace handles. This behavior explains why Anthropic advises starting from a new workspace when adopting customer-managed encryption keys (CMEK).